Ravi, an office clerk at a small catering firm, comes back on Monday to a pile of petrol receipts and bills from the vegetable supplier. He would like to stop typing each one in, but his manager insists that a person look at every entry before it reaches the books.

The Taokeh connector for Claude suits both of them. Taokeh is accounting software for Malaysian small businesses, and the connector links Claude to one Taokeh company. When Ravi hands Claude a receipt or a supplier bill, Claude files a pending draft in Taokeh, an entry that has not yet been posted to the ledger.

Someone in the company, such as Ravi's manager, then checks the draft against the original document and approves it in Taokeh. Only that approval posts it. Until the manager approves, the petrol receipt remains a pending draft.